# How to change the idle limit of a self-hosted Managed Agents worker

A worker serving a `self_hosted` environment in Claude Managed Agents (beta) holds a session until one of three things happens: the session ends, you stop its work item, or it stays idle for the worker's idle limit. The third case is configurable.

## Know what the timeout does

Reaching the limit does not close the session. The worker finishes with it and deletes the memory store directories it created at claim time. Those are local copies only, so the memories remain in the store. The same cleanup happens when you stop the worker gracefully. Sending a new event, such as a user message, leads this worker or another to claim the session and download the stores again. Time spent idle with a `requires_action` stop reason is not counted toward the limit.

## Find your setting

The default is 60 seconds, except for workers started by the `cma-sandboxes` Helm chart, which begin with 30 minutes.

- **`ant` CLI worker:** pass `--max-idle`. If `ant beta:worker poll` uses an `--on-work` script, it ignores the flag, so give it to the `ant beta:worker run` command that the script starts.
- **Helm chart:** change `sandbox.idleTimeout`.
- **SDK `EnvironmentWorker`** (the helper that polls and runs tools): set the option for your language.

| SDK | Option | Five minutes | No limit |
| --- | --- | --- | --- |
| Python | `max_idle` | `300` | `None` |
| TypeScript | `maxIdleMs` | `300_000` | `0` |
| Go | `MaxIdle` | `anthropic.Ptr(5 * time.Minute)` | `new(time.Duration)` |

A Python worker that waits five minutes looks like this:

```python
worker = EnvironmentWorker(
    client,
    environment_id=environment_id,
    environment_key=environment_key,
    max_idle=300,
)
```

When porting this configuration to TypeScript, convert the unit, because `maxIdleMs` needs `300_000` for the same wait.